A refused Claude API turn can pass to another model by two routes when the request enables the Resumable Messages beta. Your code can resend the request with the resumption token so that a different model takes over, or server-side fallback can make the switch. Whichever route was taken, one set of handling rules follows: return complete blocks as received, keep the `resumption-2026-10-08` header, clean duplicate text from the display only, and leave skipped tool calls unrun. These are the fallback block rules, named for the `fallback` content block.